An architect's best thinking happens early in the day, but he usually spends those hours digging through project folders and messages to remember where a design stands. By the time he turns to the drawings, he is already tired.

Anthropic's Claude Cowork product guide describes how Claude Cowork changes that order. The condition is that Claude Cowork is reading his folders and is connected to his apps. Once it is, the guide says, gathering context stops being his chore and is already finished when he sits down. The guide claims that mornings open up as a result, and that the work which needs a person "gets the version of you that hasn't already spent four hours hunting for context." For the architect, the practical step is to give Claude Cowork access to the folders and apps where his project material lives.